Losing every Claude for Government session at once can result from an administrative action: an administrator signed the user out everywhere, an administrator deactivated the account or organization (which invalidates all sessions immediately), or the agency moved the user to another organization. Users can also end sessions early themselves. The footer's **Sign out** button closes the session in use, and individual sessions can be signed out on the **Sessions** tab of the web portal.